**SDK or CLI: what should be sitting there picking up tool calls for my self-hosted Claude Managed Agents environment?**

The primary path is the SDK's `EnvironmentWorker` class. It wraps the whole cycle of polling Anthropic's work queue, dispatching what it finds and executing the tools in your container. Call `.run()` for an always-on worker; it loops until cancelled, so it won't return after one job. In Python the import is:

```python
from anthropic.lib.environments import EnvironmentWorker
```

If you would sooner run a command than write a program, the CLI equivalent is `ant beta:worker poll`. One host requirement to check for the SDK helpers: they need `/bin/bash` at exactly that path and don't look it up through `PATH`.